# Decision guide: is this Claude Code plugin report a policy fault or a policy choice?

You administer Claude Code plugins through managed settings, the policy your organization delivers to every machine. A report arrives that plugins aren't behaving as expected. Sort it before changing anything.

**First, match it against the four symptoms to check first.**

| What you hear | What it points to |
|---|---|
| Claude Code won't launch | The `managed-settings.json` file didn't parse |
| Nothing in the policy seems to apply | The managed source didn't load |
| A marketplace (a plugin catalog) shows `blocked by enterprise policy` | An organization setting is behind the block |
| A plugin the user disabled still loads | Another settings source re-enabled it |

**If it's the last row, get evidence from the user's machine.** Have them run `/plugin` inside Claude Code or `claude plugin list`. Each one shows `Disabled in ~/.claude/settings.json but still loads` and identifies the settings source that re-enabled the plugin. If the source is your managed policy and you meant to require the plugin, the machine is doing what you configured. If it's some other source, that is where to look next.

**If the concern is about mods, treat it as a separate decision.** Mods are the plugins that run JavaScript inside Claude Code. A request such as "we don't want plugins running JavaScript in Claude Code" isn't one of the four malfunction symptoms. It calls for a policy choice, and your organization can either turn mods off or limit them.